**Incoming live stream callbacks of `IZoomVideoSDKDelegate`**

`onBindIncomingLiveStreamResponse`, `onUnbindIncomingLiveStreamResponse`, `onStartIncomingLiveStreamResponse` and `onStopIncomingLiveStreamResponse` are four of the five incoming live stream callbacks in the Zoom Video SDK's Windows delegate. They take `bool bSuccess` and a stream key ID. The fifth, `onIncomingLiveStreamStatusResponse`, takes `bSuccess` and a list of `IncomingLiveStreamStatus`. Live stream status changes are a separate event, delivered by `onLiveStreamStatusChanged`.

```cpp
void onBindIncomingLiveStreamResponse(bool bSuccess, const zchar_t* strStreamKeyID) override {}
void onUnbindIncomingLiveStreamResponse(bool bSuccess, const zchar_t* strStreamKeyID) override {}
void onStartIncomingLiveStreamResponse(bool bSuccess, const zchar_t* strStreamKeyID) override {}
void onStopIncomingLiveStreamResponse(bool bSuccess, const zchar_t* strStreamKeyID) override {}
void onIncomingLiveStreamStatusResponse(bool bSuccess,
                                        IVideoSDKVector<IncomingLiveStreamStatus>* list) override {}
```